Design and Slides is a beta feature of Claude Desktop in Claude for Government. With it, you ask Claude for a design or a slide deck. A design can be, for example, a mockup, a poster, or a web page. Whatever you ask for opens beside your conversation, and both you and Claude can edit it. The feature is off until your administrators turn it on, and it needs Claude Desktop 6.6395.0 or later.